`ZM_RTMS_CLIENT` and `ZM_RTMS_SECRET` are the two environment variables that hold Zoom RTMS credentials in the AI integration example of the Zoom plugin, a partner-built Claude plugin in the anthropics/knowledge-work-plugins repository. The first takes the client ID and the second takes the client secret. The example covers patterns for connecting RTMS to AI services for transcription, analysis and meeting assistants, and it shows both variables with placeholder values:

```bash
# Zoom RTMS
ZM_RTMS_CLIENT=your_client_id
ZM_RTMS_SECRET=your_client_secret
```